**Q: Yesterday's workflow run in Claude Managed Agents gave mediocre results. What lever do I have to make the next one work differently?**

The lever is the agent's `system` prompt, but read the workflow from that run before you change anything. In Claude Managed Agents (beta), the agent writes each dynamic workflow from what its prompt says, so the prompt governs how a run does the work as well as when it starts.

After reading the workflow, add lines that fit the job, worded for your domain. You can ask for a second agent to review every item, for the run to survive one agent's failure, for the date and time to be passed to every agent, or for a time limit. Existing sessions copy the workflow setting at creation, so changing that setting on the agent later doesn't alter them.